**Q: I run a proxy in front of MCP servers. With the Tasks Extension, which task calls can I cache or retry without side effects?**

`tasks/get` is the one built for that. SEP-2663, the Model Context Protocol (MCP) Tasks Extension proposal created 2026-04-27, puts reading and writing in separate methods. `tasks/get` only reads a task's state and is idempotent, so a proxy, client or any other layer can cache or replay it safely. Write semantics belong to `tasks/update`, along with the window during which a write may not yet be visible because it is eventually consistent.

SEP-2663 has Final status and is kept as a historical record of the accepted design. Changes made after finalization are not reflected in it, so the current MCP specification holds the authoritative requirements.